A `PreToolUse` hook in Claude Code runs before a tool call executes and can block it. This bash script blocks commands containing "drop table":

```bash
#!/bin/bash
INPUT=$(cat)

COMMAND=$(echo "$INPUT" | jq -er '.tool_input.command // ""') || { echo "Blocked: can't read hook input" >&2; exit 2; }

if echo "$COMMAND" | grep -qi "drop table"; then
  echo "Blocked: dropping tables is not allowed" >&2
  exit 2
fi

exit 0
```

Exit 2 blocks the action, and the stderr message becomes Claude's feedback. If jq can't read the input, the script also exits 2. A missing command turns into an empty string, so the script makes no decision and exits 0.